Yusuf analyzes sales data for a furniture retailer and wonders whether a toolkit that grew out of programming work is any use for his spreadsheets and repetitive monthly processes.

The Claude Agent SDK README in anthropics/claude-cookbooks reports that others have taken it in that direction. It says that after the release of the Claude Agent SDK and its GitHub integration, developers began using it for tasks far beyond coding, and it lists five kinds of agent:

- Research agents that gather and synthesize information across multiple sources.
- Data analysis agents that explore datasets and generate insights.
- Workflow automation agents that handle repetitive business processes.
- Monitoring and observability agents that watch systems and respond to issues.
- Content generation agents that create and refine various types of content.

Data analysis and workflow automation match Yusuf's needs, though the recipes assume some familiarity with Claude Code.